"Can't we just use the region closest to the office?" asks a junior developer at a wedding seating planner while filling in two Terraform files, one for each AWS-based Claude offering the company uses.

In the Anthropic Terraform provider, each platform has its own rule for the region. Both platforms demand `aws_region` and `aws_account_id`, so neither line can be dropped.

For Claude Platform on AWS (`platform = "aws"`), `aws_region` has to be the AWS region of the workspace named in `workspace_id`.

For Claude Managed Agents on Amazon Bedrock (`platform = "bedrock"`), `aws_region` has to be one of the AWS regions in which Claude Managed Agents is available:

```hcl
provider "anthropic" {
  platform       = "bedrock"
  aws_region     = "us-east-1"
  aws_account_id = "123456789012"
}
```

In both files, the provider stops if the AWS credentials belong to an account other than `aws_account_id`.